**Q: I assumed the Claude Agent SDK just hands me an error result when a forked run fails, so I skipped exception handling. Now my script crashes. Why? And is the fork's ID lost?**

A single-shot `query()` call does yield the error result, but afterwards it raises in Python and throws in TypeScript. Wrap the forking call in `try`/`except` or `try`/`catch`.

```python
forked_id = None
try:
    async for message in query(
        prompt="Instead of JWT, outline how OAuth2 would work for the auth module",
        options=ClaudeAgentOptions(resume=session_id, fork_session=True, max_turns=5),
    ):
        if isinstance(message, ResultMessage):
            forked_id = message.session_id
except Exception as error:
    print(f"Session ended with an error: {error}")
```

Whether you have the ID depends on the failure. After an error result, the loop has already stored the fork's session ID. Connection or process failures yield no result message, so in this Python code `forked_id` stays `None`.